# How to Delete a File from the Claude API with curl

These steps remove one file through Delete File, the Files API endpoint at `DELETE /v1/files/{file_id}` in the Claude API's beta reference. They use the host `api.anthropic.com`.

**1. Set two shell variables.** Put your API key in `ANTHROPIC_API_KEY` and the ID of the File in `FILE_ID`. That ID fills the endpoint's only path parameter, a string named `file_id`.

**2. Send the request.** Select the method with `-X DELETE`, pass the version header, and supply the key as a bearer token in the `Authorization` header:

```bash
curl https://api.anthropic.com/v1/files/$FILE_ID \
    -X DELETE \
    -H 'anthropic-version: 2026-10-21' \
    -H "Authorization: Bearer $ANTHROPIC_API_KEY"
```

The version header sits in single quotes because it is a fixed string. The authorization header needs double quotes so that the shell expands `$ANTHROPIC_API_KEY`.

**3. Read the reply.** When the deletion succeeds, the status is 200 and the JSON body is short:

```json
{
  "id": "file_011CNha8iCJcU1wXNR6q4V8w",
  "type": "file_deleted"
}
```

**4. Compare the ID.** The `id` in the body identifies the deleted file, so you can check it against the value that you placed in `FILE_ID`. In the reply above, the file removed was `file_011CNha8iCJcU1wXNR6q4V8w`, which corresponds to a request sent to `/v1/files/file_011CNha8iCJcU1wXNR6q4V8w`.